Overnight, a ferry operator's timetable agent kept looking up sailings for a single passenger question until someone killed the process. On a different day it showed an unfinished reply as if it were complete. The agent is a hand-written Python loop on the Claude API, using `claude-opus-5-6` with adaptive thinking, and its only exit is this check:

```python
if response.stop_reason != "tool_use":
    break
```

That check treats every other stop reason as a finished answer. Two additions belong in such a loop before production. The first is handling for the remaining stop reasons, such as `max_tokens`. The second is a limit on how many requests one turn may send, where a turn is all the requests that answer one question. If the team would prefer not to maintain the basic loop by hand, the tool runner is the ready-made option, because it runs the same loop for the developer.